A `{"type": "github_repository"}` entry in a session's `resources` list mounts a repository in Claude Managed Agents (beta), and that same request loads the skills in its root `.claude/skills` directory. With the Anthropic Python SDK:

```python
session = client.beta.sessions.create(
    agent=agent.id,
    environment_id=environment.id,
    resources=[
        {
            "type": "github_repository",
            "url": "https://github.com/org/repo",
            "mount_path": "/workspace/repo",
            "authorization_token": "ghp_your_github_token",
        },
    ],
)
```

Nothing in the call is specific to skills. The platform doesn't review what it loads, so point `url` only at a repository you trust.